A language-school startup wants an agent to produce one finished file: a placement test with an answer key. Its developer plans to send a chat-style request and then a second event describing what "done" looks like.

In Claude Managed Agents, a job that ends in a single checkable deliverable (an artifact, a report, a PR) has its own default opening event, `user.define_outcome`. It replaces `user.message` as the kickoff rather than following it. The event states the task along with a rubric, meaning a list of criteria, and the harness that runs the agent grades each iteration against that rubric while the agent revises until it passes.

The two-event plan should therefore be dropped. A session starts with `user.define_outcome` or with `user.message`, never both. A placement test can be checked against criteria, so the developer sends only `user.define_outcome` through the Python SDK's `client.beta.sessions.events.send`.